A developer deciding what to record about a user on Claude Platform should keep sensitive personal data out of the profile's `metadata`. The organization's own key doesn't protect that field, or `name`, or other profile fields; Anthropic's key does. User profiles are one of the data categories excluded from CMEK, the customer-managed encryption keys feature.